**Q: I want to move a saved login in Claude from "Always allow" back to the mode that asks first. Is there anything to watch for?**

Yes, finish the whole process. Switching a login between "Always allow" and "Ask every time" needs your passkey, and you may have to enter the site's password again. When you go back to "Ask every time," there is a step that locks the login with your passkey. Until you complete that step, Anthropic still holds the key to decrypt the password. The switch is in Settings > Capabilities > Saved logins, after you select the login. Saved logins let Claude sign in to websites for you in its browser and are in beta, rolling out gradually on Pro, Max, and Ultra plans in the US.